A Go terminal app may show Claude's reply live and still want the whole message at the end, for example to inspect its content blocks. The Anthropic Go SDK covers this by building the message up from the stream's events. Declare `message := anthropic.Message{}`, feed it each event from `client.Messages.NewStreaming`, and handle the error that may come back. The method doing the work is `Accumulate`.

```go
message := anthropic.Message{}
for stream.Next() {
	if err := message.Accumulate(stream.Current()); err != nil {
		panic(err)
	}
}
if err := stream.Err(); err != nil {
	panic(err)
}
fmt.Printf("%+v\n", message.Content)
```